# Conversational Interfaces and Resilience: Accenture's Technical Argument

Accenture's outlook in Anthropic's 2026 State of AI Agents report builds an argument in four steps, moving from a forecast to a piece of infrastructure.

The forecast comes first. Accenture expected AI agents to become essential enterprise tools in 2026, taking on complex workflows and team collaboration at scale. What makes this possible, in the firm's view, is the conversational interface: a way for people to interact with AI through natural dialogue instead of rigid commands.

The second step explains why such an interface is needed. According to Accenture, a standalone language model struggles with complex tasks for two reasons. It lacks external context, and it can't take action independently. Pairing the model with a conversational interface unlocks capabilities such as coding through dialogue.

Third, Accenture named resilience as the technical challenge. Traditional stateless systems are optimized for scalability, but they lose context when disrupted. An AI interaction has to tolerate interruptions, and Accenture listed network glitches, user breaks and system restarts as examples. Continuity must survive these events, much as a human conversation naturally resumes after a disruption.

The last step is the firm's own response. At the time of the report, Accenture's Center for Advanced AI was building infrastructure based on Model Context Protocol (MCP) to enable stateful, resilient AI communication. The features it named were resumability, redelivery and direct LLM (large language model) sampling. The stated goal was agents that work seamlessly across platforms while preserving progress and context.